**One invisible character and a 400 error**

Suppose a template builds the closing `assistant` message of a Claude Messages API request and leaves a blank at the end. On Claude 4.5 and earlier models, such as Claude Opus 4.5, the request comes back as a 400 error even though those models take developer-written closing messages, called prefills. Reading the error's `message` reveals the reason. Finish the text on a visible character, because a prefill can't end in whitespace.